**Q: A teammate told me to "set up Workload Identity Federation" before our Claude OAuth work. What is that, and where does it live?**

Workload Identity Federation is a feature of the Claude Console. Your organization uses it to register your identity provider, meaning the service in your own infrastructure that signs short-lived JWTs and publishes its public keys as a JSON Web Key Set (JWKS). The purpose of the registration is that Anthropic accepts JWTs signed with your keys.

It matters for Claude Platform OAuth because your back end can authenticate your OAuth app with a client assertion, a JWT from that identity provider. `auth.claude.com` checks the assertion against the keys registered for its issuer. Claude Platform OAuth is in beta and might not be suitable for production use.